`outreach-composer`, a skill in Anthropic's Small Business plugin, requires Gmail or Microsoft 365 for its connected path and can optionally use Apollo, Clay, HubSpot and Mailchimp. With no connectors it works draft-only, producing text the owner can paste anywhere. `speed-to-lead`, another skill in the same plugin, has a two-part requirement: HubSpot plus Mail, a category that either Gmail or Microsoft 365 satisfies. Calendar and RingEx Chat are optional for it, and its zero-connector fallback is forwarded or pasted inquiries.